Between site visits, a roofing contractor named Graciela types one word to Claude from her phone: "pipeline." She might want the total value of her open deals, or she might want to know whom to call next.

The lead-triage skill in Anthropic's small-business plugin, which scores and ranks inbound HubSpot leads, treats that single word as an ambiguous trigger. When a user says only "pipeline" with no qualifier, the skill tells Claude not to score leads. Claude asks first:

*"Quick pipeline overview (deal stages + total value) or prioritized call list?"*

It then routes according to her answer. If Graciela wants the overview, that means deal stages and total value. If she wants the prioritized call list, the skill goes on to score her leads and return them ranked, with talking points.